**Contents of an out-of-office handoff message**

The out-of-office handoff message is the pinned post that Claude Tag (Claude in Slack) answers from in your own channel, the one created for you and Claude, while you're away. It should state four things:

- who is covering for you
- where each piece of work stands
- what to point people at
- what holds until you're back

As an example of the last item, the message might ask that the pricing config be left alone until you return.